**Apart from its IndexedDB databases, what does the Claude for M365 add-in put in the browser's local storage?**

Local storage, which is scoped to the browser profile, holds the add-in's settings, onboarding and terms flags, and the active sign-in profile. It also holds two identifiers: a per-installation identifier and a one-way hash of the user's Entra ID object ID. Chat history can be keyed to either one.

Where sensitivity label checks are on for your organization, Claude for M365 adds three things: the IDs of the Microsoft Entra tenants linked to the organization, the IDs of the labels it blocks, and when the add-in last checked them.